**`autoUpdaterEnforcementHours`**

`autoUpdaterEnforcementHours` is a Claude Desktop policy key that sets how many hours pass before Claude is forcefully restarted to apply a prepared update. It takes an integer from 1 to 72, and the default is 72. Team and Enterprise administrators deploy it as a system policy, and the Enterprise plan also offers it in Organization settings (beta). On Windows, the machine-wide value is a DWord:

```powershell
Set-ItemProperty -Path "HKLM:\SOFTWARE\Policies\Claude" -Name "autoUpdaterEnforcementHours" -Value 72 -Type DWord
```